**Q: I copied my PNG code for the Claude API and changed "image" to "document". I assumed the media_type line could stay as "image/png" since Claude looks at the pages visually anyway. Is that right?**

That line has to change too. When you send a PDF to Claude through the Claude API, the `"media_type"` inside the block's `"source"` is `"application/pdf"`, not an image media type such as `"image/png"`. The media type labels the format of the file you are sending, and that file is a PDF even when it contains pictures or charts. The corrected block in Python, where `file_bytes` is the base64-encoded PDF string:

```python
{
    "type": "document",
    "source": {
        "type": "base64",
        "media_type": "application/pdf",
        "data": file_bytes,
    },
}
```